**Q: My understanding is that if I borrow a routing from a similar part, Claude for Manufacturing's quote-build puts it on the bottom rung. Have I got that right?**

You have. A similar part's routing lands on rung 4, called first principles, which is the last rung of the `quote-build` skill's hours ladder and covers everything the three higher rungs do not. Library feeds, the estimator's judgement and a feature path with no cutting data fall there too. A rung 4 figure always names what would firm it up, for example "a current routing, or plant SFM for 4140 with a 0.5 in carbide end mill". The skill never presents a first-principles figure as anything firmer than it is.